**Q: I work in Databricks most days and just started using Claude. Is there a plugin for it, and which parts of Databricks does it actually cover?**

Yes. The Claude plugin marketplace lists a plugin called Databricks, which gives Claude a set of Databricks skills. Its listing names eight areas: the CLI, Apps, Lakebase, Model Serving, Lakeflow Jobs, Spark Declarative Pipelines, Declarative Automation Bundles (abbreviated DABs), and classic-to-serverless migration. Seven of those name Databricks tools or features, and the last is a task, migrating from classic to serverless. The marketplace page has an "Add to Claude" button. Besides skills, the Databricks plugin includes the `/doctor` and `/setup` commands and three hooks.